**Q: Regular members in our organization sometimes ask for a coworker to be invited. They aren't admins, so does that leave any trace I can query?**

A: It does. The Compliance API records `end_user_invite_requested` when a non-admin member submits an invite request for a new organization member. The event describes the submission of the request, so don't read it as meaning the new person has joined. You can retrieve these events with the `activity_types[]` filter on the activity feed, which lists activities for the authenticated tenant: your parent organization, or the organization itself if it has no parent.

```
GET /v1/compliance/activities?activity_types[]=end_user_invite_requested
```